**Changing which policy outranks another for Claude Desktop 3P**

A user in more than one group can fall under several permission policies in Claude Desktop 3P, and for most settings the higher-ranked policy that sets a value supplies it. To move one policy above another, an administrator drags it into a new position in the Enterprise Admin Console. The displayed order is the ranking itself, and it is found under **Organization settings > People > Permission policies**.